Only unseen agent output should be printed after a Java client rejoins a Claude Managed Agents session (beta). The live loop first discards any event whose id it has already recorded, so printing comes second. For a remaining event that is an agent message, every content block is visited, and a block is written to standard output when its text is present. The branch that does the printing is guarded by `event.isAgentMessage()`:

```java
// after the dedupe check
if (event.isAgentMessage()) {
    event.asAgentMessage().content().forEach(block ->
        block.text().ifPresent(textBlock -> System.out.print(textBlock.text())));
}
```